**Taking a URL policy to production**

A URL policy, the function that allows or refuses `navigate` URLs in Claude's beta browser toolset for Python and TypeScript, is yours to write and yours to harden. Assume an attacker can pick any hostname or URL that originates in page content. The policy can't observe clicked links, submitted forms, redirects or a page's own requests; only the driver sees those, so intercept requests there. Add egress rules on the container for whatever escapes all URL checks.